**Q: We picked 28 days for Claude Enterprise sessions and now want 7. Will that only affect new logins?**

No, it affects current sessions too. You can change the Shortened session length duration, which is the maximum time before users must sign in again, at any time by selecting a new value from the dropdown. When the new value is shorter, sessions older than it expire immediately. Sessions that were scheduled to expire beyond the new duration have their expiration shortened accordingly. Moving from 28 days to 7 days would end a 12-day-old session on the spot. The same rules hold when a Console Admin shortens the duration in a Console account.